**Everything on AWS needs the `anthropic.` prefix for Claude Sonnet 5.5, correct? I added it to all three of our AWS configs.**

That exact form is right for only one of the three. Each AWS offering names Claude Sonnet 5.5 its own way:

| AWS offering | Model ID |
| :--- | :--- |
| Amazon Bedrock | `anthropic.claude-sonnet-5-5` |
| Amazon Bedrock (bedrock-runtime) | `global.anthropic.claude-sonnet-5-5` |
| Claude Platform on AWS | `claude-sonnet-5-5` |

Keep your prefix for Amazon Bedrock, put `global.` in front of it for bedrock-runtime, and remove it for Claude Platform on AWS. The bare `claude-sonnet-5-5` is also the ID on the Claude API, Microsoft Foundry, and both Claude Models on Google Cloud offerings (Google managed and Anthropic managed).